**Worked example: reaching a decision in the Prior Authorization Review Skill**

Suppose a reviewer at a health insurance payer is using the Prior Authorization Review Skill (`prior-auth-review-skill`, anthropics/healthcare repository on GitHub). The first stage, or subskill, has already assessed a request and recommended APPROVE. The reviewer agrees to continue, and Subskill 2, Decision & Notification, begins.

Its first step is to load the assessment that Subskill 1 produced. The recommendation can then be confirmed or overridden. The skill's README says that users may accept, reject or override any recommendation with documented justification, and that AI-generated recommendations need confirmation by appropriate professionals before they become final.

If the reviewer confirms the approval, the subskill generates an authorization number. Had the outcome been a denial, it would have produced a denial rationale. In either case it goes on to write the notification letter for the provider and to document a complete audit trail. The listed time for this stage is 1-2 minutes, and it ends with `waypoints/decision.json` and the letter.

Now suppose the decision file cannot be written. Two of the skill's four listed good practices apply here: provide clear, actionable error messages, and give users options when things go wrong. For a file write error, the skill has Claude show the error with the file path, check permissions and disk space, and offer a retry.

The remaining two practices cover the review more widely. Data quality is to be validated at each step, and calls to MCP connectors (the servers used for provider, diagnosis code and coverage lookups) are to run in parallel where possible.